**Comparing `validate-plugins`, `bump-plugin-shas` and `scan-plugins`**

Three CI actions for plugin marketplaces live in the GitHub repository anthropics/claude-plugins-community, which its README marks as deprecated. They differ in purpose, in the permissions they need and in whether they use a secret.

| Action | Role | Permissions | Secret |
|---|---|---|---|
| `validate-plugins` | Gate | `contents: read` | None |
| `bump-plugin-shas` | Maintenance loop | `contents: write`, `pull-requests: write` | None |
| `scan-plugins` | Policy layer | `contents: read` | `ANTHROPIC_API_KEY` |

Scope is the first difference. The gate, `validate-plugins`, covers both the marketplace and the changed plugins, applying invariants I1–I11 and running `claude plugin validate`. The policy layer, `scan-plugins`, looks at changed external plugins and gives them a Claude-based safety review, which is non-blocking by default. The maintenance loop, `bump-plugin-shas`, looks for external SHAs that have gone stale, validates at the new HEAD inline, and opens one pull request.

Write access is the second difference. Only `bump-plugin-shas` needs it, in the form of `contents: write` and `pull-requests: write`. The other two actions run with `contents: read`.

Secrets are the third. Neither `validate-plugins` nor `bump-plugin-shas` uses one. `scan-plugins` uses `ANTHROPIC_API_KEY`, and when that secret is unset it becomes a graceful no-op.